**Decision guide: what proposal-builder does when information is missing**

Owners rarely have complete records, so the pricing method of the proposal-builder skill, part of Anthropic's small-business plugin, tells Claude how to handle each gap.

**Is a ledger connected?** If MYOB, NetSuite, QuickBooks, Xero or Zoho Books is connected, Claude pulls invoices with line detail as comparables, the past jobs that a new price is built from. If none is, it can turn to customer charge history in PayPal, Square or Stripe, with the limit that these show totals only and the owner must provide the line arithmetic. Past proposals in Drive or M365, an uploaded price list or rate card, and material that the owner pastes in are further places to look.

**Is there a comparable for every line?** Where a line has none, Claude does not make one up. It leaves a placeholder, names exactly what is needed and completes everything else:

```
Line 3 — Controls integration:  $______

I have no comparable for controls work in your history and no rate card entry.
Everything else is priced and ready. Give me a number for this line and the
proposal is done.
```

Answering this takes the owner five seconds. A fabricated USD 4,200, by contrast, must be noticed, distrusted and replaced, and it might slip through.

**Do past proposals show standard terms?** If they do, Claude uses those terms. Only when none exist does it apply conservative defaults, each flagged for the owner to confirm:

- Deposit of 30% to 50% for material-heavy work, and less for pure labor.
- Payment at net 15 or net 30, matched to what the owner's invoices already say.
- Validity of 30 days, shortened when material prices are moving.
- Written approval of change orders before work proceeds.